A developer estimating costs for a log-investigation agent multiplies the full conversation length by the input price on every turn. The estimate ignores how much of each prompt is repeated, and some diagnostic jobs take longer than five minutes.

Prompt caching on the Claude API changes the arithmetic. Anthropic priced its Claude Opus 5.5 agent runs as a customer would be billed with a cache breakpoint at the end of each request and the 5-minute cache lifetime. In that setup, each request reads the previous request's prompt from the cache and writes only the remainder.

Two cases write the whole prompt: the first request, and any request that starts more than 5 minutes after the one before it. A slow diagnostic job can trigger the second case. The developer should count most turns as a read plus a partial write, and those exceptions as full writes.